Base44 lists legacy system replacement as one of its uses. In the Claude Marketplace listing for this app-building platform, the term means rebuilding outdated internal tools so that they have a modern interface and current integrations. The listing says the rebuild can be done without a full development cycle.